**`disallowed_tools` for an MCP-only agent**

`disallowed_tools` is a parameter of `ClaudeAgentOptions` in the Claude Agent SDK for Python that lists tools the agent may not use. The Claude Cookbook's Git example sets it so that the agent works only through its MCP (Model Context Protocol) tools and does not, for instance, run git commands through Bash. Here `git_mcp` is the dictionary defining the Git server:

```python
ClaudeAgentOptions(
    mcp_servers=git_mcp,
    allowed_tools=["mcp__git"],
    disallowed_tools=["Bash", "Agent", "WebSearch", "WebFetch"],
)
```

`"Agent"` in that list is the subagent tool, which was named `"Task"` before claude-agent-sdk 0.2.